Claude for Outlook is installed from the Microsoft Marketplace. Anthropic's Claude changelog gives that install as the way for a user to start with the add-in, which brings Claude to the Outlook inbox and calendar. The add-in is generally available on all paid plans, and the user's mailbox must be on Exchange Online on every Outlook client.